An export tool is the typical place for a Claude connector to return a file, because handing over a file is its purpose. Such a tool needs to be safe to run again. Results that report a failure with `isError: true` shouldn't offer files. Only a tool of this kind, in a result not marked as an error, should add a target to the `downloads` array of the experimental `io.modelcontextprotocol/files` MCP extension.